**If a stream gets cut off, is the text I already received usable as the answer?**

*Our service shows Claude API output as it streams, using the Python SDK, and saves whatever came through. I'd assumed a request either fully succeeds or returns nothing. Do we need special handling?*

You do, because streaming isn't all-or-nothing. When a Claude API stream is interrupted, the content you hold may be incomplete, so your application needs a path for partial responses instead of saving them as finished answers.

Two signals help. The `message_stop` event fires once at the end to mark the message complete, and in Python a lost connection can be caught as `anthropic.APIConnectionError` and retried. Set timeouts as well, choosing values that suit your application.